The symptom looked like a stale cache. Joaquín, working on a plant-nursery care-tips app, had pointed a saved `ant` CLI sign-in at the team's new workspace, yet his commands kept showing the old workspace's resources. The command he had run was:

```bash
ant profile set workspace_id wrkspc_01... --profile other-ws
```

The cause is the token. A profile, the CLI's saved sign-in, has a config and a credential, and that command changed only the config. The token from his earlier interactive sign-in is still scoped to the old workspace, so the CLI sees only the resources that belong there. Signing in again under the same profile issues a token for the new workspace:

```bash
ant auth login --profile other-ws
ant auth status
```

The second command prints the workspace that the active token is scoped to.